**Link request: is there an official cookbook for Claude API latency that I can drop into our team wiki?**

Yes. Anthropic publishes a cookbook titled "Latency optimization on the Claude API", available at this address:

https://platform.claude.com/cookbook/latency-optimization-latency-optimization

The words "latency-optimization" appear twice in the path, so copy the URL exactly as written. One note worth adding beside the link in your wiki: whatever change a teammate decides to try, it counts as a win only after your project's eval shows that quality held and a measurement shows that the wait fell on your own workload.